**Frameworks usually leave me with theory and nothing I can use on a workday. Does Claude Academy's AI fluency material for small businesses connect to real tasks?**

It does. "AI Fluency for small businesses" on Claude Academy takes the 4D Framework (Delegation, Description, Discernment, and Diligence) and applies it to everyday business tasks like research, customer data, and operations. The resource also addresses doing that work with AI while staying true to your business's mission and values. Its audience is small business owners and staff, and its stated goal is practical AI collaboration skills.